Missed cheap probes appear in both real Claude migration programs once they are replayed under the model × effort walk, a structured search that steps down a model tier on a pass and up in effort on a fail. The ordinary-workload program never tested the next tier below its winner. The frontier-hard program never fired the mid tier's low-effort cell, even though that cell was projected cheaper than the ones it did run. The walk's rules lead to both probes.